High volume, fixed rules and measurement that teams already carry out are the qualities that make an investment firm's middle-office operations a good fit for AI agents. That argument comes from Anthropic, in its guide "The AI Investment Firm". The division of labor it sets out keeps people in charge: the operations team directs the work, while agents look into reconciliation breaks, meaning records that do not match, and monitor the shared inboxes.